`opus` and `sonnet` are Claude Code model aliases, short names that select a model without an exact version number. In v2.1.352, their behavior changed for Claude apps gateway sessions: both aliases began resolving to the versions that the gateway sets. The change applied to those two aliases and to sessions that run through the Claude apps gateway.